Requests made while Inference hooks enforcement is suspended by the circuit breaker leave no individual Inference hooks entries in the Activity Feed. Anyone reviewing a Claude Enterprise organization's feed after an AI security server outage has one record per trip to work from, and nothing else in the feed documents that period. If the breaker tripped twice, expect two such records. The activity to search for is `inference_hooks_circuit_breaker_tripped`.